Why did the allowance not reset? A 3D-printing service's quoting agent sends a new request after each of its own tools runs, and the engineer assumed that each request came with two fresh consultations of the stronger model. Instead, a later request returned `max_uses_exceeded`.

The agent uses the Messages API advisor tool (beta header `advisor-tool-2026-03-01`), in which an executor model consults an advisor model, with `max_uses` set to 2. That cap counts per turn, and one turn may stretch over several requests. A request belongs to the ongoing turn if its last message holds nothing but `tool_result` blocks, or if it resumes after `pause_turn`. Advisor calls made earlier in the turn use up the same allowance.

One case differs. When a turn is resumed with a resumption token, through Resumable Messages (in beta), `max_uses` is applied request by request, so the turn's total can exceed it.